**Q: In the Agent SDK workshop, do I need `ENABLE_MEMORY` so the agent can follow up on what I said two messages ago?**

No, that already works. Within-session memory, where a follow-up question keeps its context, is available at every stage of Anthropic's Python Agent SDK workshop with no toggle, because `ClaudeSDKClient` preserves conversation history while it is connected.

`ENABLE_MEMORY` unlocks something different in Stage 3: cross-session memory. That is the case where you close the terminal, run the agent again tomorrow, and it still knows your preferences. Remembering across sessions needs a persistence layer, and that is the part Stage 3 adds.